**Every example of unbuffered tool streaming that I've seen uses `claude-opus-5-6`. We run `claude-sonnet-4-6`. Is an upgrade needed first?**

You can stay where you are. Fine-grained tool streaming, which sends a tool's input to the client as it's generated, is available on every Claude model. What switches it on is `eager_input_streaming` on a user-defined tool in a streaming request. With the Python SDK:

```python
import anthropic

client = anthropic.Anthropic()

with client.messages.stream(
    model="claude-sonnet-4-6",
    max_tokens=1024,
    tools=[
        {
            "name": "get_weather",
            "description": "Get current weather for a city",
            "eager_input_streaming": True,
            "input_schema": {
                "type": "object",
                "properties": {"city": {"type": "string"}},
                "required": ["city"],
            },
        }
    ],
    messages=[{"role": "user", "content": "Weather in Paris?"}],
) as stream:
    for event in stream:
        if event.type == "content_block_delta" and event.delta.type == "input_json_delta":
            print(event.delta.partial_json)
```

The API doesn't validate these fragments, so the joined string may be invalid JSON.